`/build-zoom-meeting-app` is a slash workflow in the partner-built Zoom plugin for Claude, kept in the GitHub repository anthropics/knowledge-work-plugins. It is implemented as a skill whose name is `build-zoom-meeting-app`, and its job is building or embedding a Zoom meeting flow. The skill's description lists when to use it: implementing Meeting SDK joins, web or mobile meeting embeds, meeting lifecycle flows, or deciding between Zoom's Meeting SDK and Video SDK.

```yaml
name: build-zoom-meeting-app
description: Build or embed a Zoom meeting flow. Use when implementing Meeting SDK joins, web or mobile meeting embeds, meeting lifecycle flows, or when deciding between Meeting SDK and Video SDK.
```